**All our calls are ZDR-eligible Messages API requests made directly on Claude Platform. Can records still be missing from Access Transparency?**

Yes, two gaps remain even when the API itself is eligible for zero data retention (ZDR).

One concerns where the data is kept. On Claude Platform (the Claude API), Access Transparency has no record for data in customer-owned storage.

The other concerns workspaces. If Access Transparency is on for only some of your workspaces, the others get no records. When Anthropic enables the feature for your organization as a whole, it covers all workspaces, which closes this second gap. Before reading a lack of `anthropic_access` events as a lack of human access by Anthropic personnel, confirm both points.